**What does Claude's Prior Auth Review skill actually do with a request?**

*I keep hearing there's a prior auth skill for Claude. Does it approve or deny requests on its own, or what?*

It isn't built to have the final word. The Prior Auth Review sample skill, also called the Prior Authorization skill, takes the documentation in a prior authorization request packet, digests it, and runs several initial checks. Those checks are meant to be verified by a human reviewer. The skill does a first pass through the packet, and a person on the clinical review side then confirms what it found. It is also a sample skill, offered as a starting point for you to customize, so read its README.md file before putting it to use.